**Q: I tried redeploying the old release of self-hosted Claude Managed Agents and it failed, so now I'm restoring a backup with Docker Compose. I figured `docker compose down` goes in the new release's folder. Correct?**

Not in your case. Run `docker compose down` in the Compose directory where the stack was last started. After a failed redeploy, that's the old directory.

Once the stack is down, go to the old Compose directory if you aren't there already, and stay in it for the remainder of the restore. Bring up only the database:

```bash
docker compose up -d --wait postgres
```

Before the `down` command, run `unset CMA_SANDBOX_WORKSPACE_KEEP`, since a value in your terminal can turn idle cleanup back on.